**How to add, inspect and remove a domain on a Claude Tag bundle in TypeScript**

These steps use the Anthropic TypeScript SDK's beta namespace `client.beta.organization.claudeTag.bundles.domains`. It holds `create`, `retrieve`, `update`, `list` and `delete`, and this walkthrough uses all of them except `update`. In the code, `client` is an SDK client, `bundleID` identifies a bundle, `domainID` identifies one of its domains, and `params` stands for the parameters of each separate call.

1. Add the domain. Call `create` with the bundle's identifier. The SDK sends POST /v1/organizations/claude_tag/bundles/{bundle_id}/domains and hands back a `BetaClaudeTagBundleDomain`.
2. Look at the bundle's domains. Call `list`, again with the bundle's identifier. The path is the same as in step 1, the verb is GET, and the result is a `BetaClaudeTagBundleDomainsPageCursor`.
3. Read one domain. Call `retrieve` with the domain's identifier. This is GET /v1/organizations/claude_tag/bundles/{bundle_id}/domains/{domain_id}, and it yields a `BetaClaudeTagBundleDomain`.
4. Remove the domain. Call `delete` with the domain's identifier. The request is DELETE on the path from step 3, and the response type changes to `BetaClaudeTagDeletedBundleDomain`.

```ts
// 1. BetaClaudeTagBundleDomain
const created = await client.beta.organization.claudeTag.bundles.domains.create(bundleID, { ...params });

// 2. BetaClaudeTagBundleDomainsPageCursor
const page = await client.beta.organization.claudeTag.bundles.domains.list(bundleID, { ...params });

// 3. BetaClaudeTagBundleDomain
const domain = await client.beta.organization.claudeTag.bundles.domains.retrieve(domainID, { ...params });

// 4. BetaClaudeTagDeletedBundleDomain
const removed = await client.beta.organization.claudeTag.bundles.domains.delete(domainID, { ...params });
```

Four calls produce three result types, because steps 1 and 3 both return the domain object.